`memory_store.*` names a family of three webhook event types that Claude Managed Agents added on July 22, 2026. It arrived together with `environment.*`, a family of four event types. The two groups cover the lifecycle of memory stores and of environments, respectively, and they let an application react to lifecycle changes without polling for them.